A solo practitioner doubts that software can find testimony supporting a legal claim when nobody in the room ever spelled out what must be proven. Dylan Ruga, President and Chief Legal Officer at Steno, described a case of this kind. While litigating a legal malpractice case, he asked the model behind Steno's Transcript Genius platform, Claude 3 Opus, to find all evidence of legal malpractice in a particular transcript. By Ruga's account, "The model was able to understand four things you need to prove legal malpractice and find specific evidence relevant to those four things." He called this "super impressive," because nothing in the transcript itself talked about the elements of proving a legal malpractice case. The example is Ruga's report of one request in his own case.